Feedback that is "encouraging, academically appropriate, and focused on helping students improve" is how Owen Morgan, CTO of the education company Dolly, described what Dolly gets from its AI model. He said the comments are consistently clear and constructive, like those teachers would write themselves. In Dolly's evaluations, the same model was also more accurate than other models at generating structured outputs, by Morgan's account. That model was Claude, in a version he did not specify.